Henrik is writing a converter that turns a hotel's stored guest-chat transcripts into input for Claude. He has assumed that each entry in a conversation comes in one of two kinds, from the guest or from the assistant, and wants to check before fixing his types.

The Claude Messages API defines three. Its `POST /v1/messages` endpoint takes a structured list of input messages, and the type for a message, `MessageParam`, is a union:

```
MessageParam = UserMessageParam or AssistantMessageParam or SystemMessageParam
```

Besides `UserMessageParam` and `AssistantMessageParam`, there is `SystemMessageParam`. A two-case definition would omit that third type, so Henrik gives his converter's message type one variant for each of the three, and any branching over messages covers the user, assistant and system cases.